# Worked example: automating three recurring jobs with Claude Code

A developer has three chores that come back regularly and wants Claude Code to take them over. Each one calls for a different form of automation.

**Job one: a prompt that should run on a schedule.** The developer has been typing the same request by hand, and nothing about it requires the team's own pipeline. It becomes a routine, which is a scheduled prompt that runs on Anthropic infrastructure.

**Job two: a step that belongs in the team's pipeline.** Because this job has to run in a pipeline the team owns, the developer uses headless mode, the Claude Code option for that case.

**Job three: bringing Claude into pull requests.** Two tools wire Claude into pull requests: managed code review and the GitHub action. The developer looks at these for the third job.

**Checking the results.** Automation removes the developer from the work, so the last step is deciding how much to verify. The rule taught in the Claude Academy course Claude Code in Action is to verify unsupervised runs in proportion to how little they were watched. A scheduled routine that ran with nobody looking therefore gets a more thorough check than a session the developer followed closely. The same reasoning applies to the headless job whenever it runs unattended.

Routines, headless mode, managed code review and the GitHub action are all part of that course's material on automating repeat work.